Hunting through an existing workspace's settings, the developer of a bird-identification app can't find a way to edit where uploaded photos are processed and data is kept.

That location is the workspace geo. It controls where data is stored at rest and where endpoint processing, such as image transcoding and code execution, occurs. On Claude Platform it is set when a workspace is created and can't be changed afterward, so setting it means creating a new workspace in the Claude Console:

1. Go to `platform.claude.com/settings/workspaces`.
2. Click **Create workspace**, which opens `platform.claude.com/settings/workspaces/new`.
3. Enter a name, confirm the value in the **Workspace geo** field, and click **Create workspace**.

Currently `"us"` is the only available value. Workspace geo isn't configurable on Claude Platform on AWS or on Claude Models on Google Cloud (Anthropic managed).